**Chrome DevTools MCP looks all-or-nothing to me. I only need simple browser stuff, so there's no lighter option, correct?**

There is one. Chrome DevTools MCP, the Claude marketplace plugin (chrome-devtools-mcp) for controlling and inspecting a live Chrome browser from a coding agent, offers a slim mode. Its listing describes slim mode as available "for lighter, basic browser tasks". The plugin as a whole provides 29 tools across browser automation, performance profiling, network analysis and debugging, and slim mode is the option meant for cases like yours, where the browser work is basic.